**Comparison: Claude Fable 5.1 and Claude Mythos 5.1**

Anthropic released these two models side by side. As its changelog describes them, they differ in who can use them and share a set of technical rules.

**Where they differ**

Claude Fable 5.1 can be reached through Microsoft Foundry, Google Cloud, Amazon Bedrock, and the Claude API. Claude Mythos 5.1, which shipped alongside it, is meant for Project Glasswing participants.

**What they share**

*Thinking.* Fable 5.1 and Mythos 5.1 both run with adaptive thinking always on.

*Thinking blocks.* These are the portions of a response that contain the model's thinking. On either model, a block may be sent back to the model that wrote it or to a newer model, and to no other. An older model is therefore not a valid destination.

*Tool choice.* The `tool_choice` setting controls how a request directs the model's tool use. A request that uses the type `any` or the type `tool` gets a 400 error from Fable 5.1, and Mythos 5.1 responds the same way. Developers are directed to structured outputs or strict tool use instead.

*Cache reads.* Reusing previously cached content became cheaper with this release, with the rate falling to $0.25 per million tokens. That figure applies to Fable 5.1 and Mythos 5.1 and should not be assumed for other Claude models, whose cache-read prices vary.